`mip_label_guid` is the identifier type with which Claude for Office `access_policies` statements match a Microsoft Purview sensitivity label. It matches on the label's GUID, which stays stable across renames and locales. An admin building label-based rules collects these GUIDs first. That step can be skipped when every rule matches on a file path and none depends on a label.